# Matching TRES plugin feedback to a transaction or reconciliation skill

In Step 2 of `tres-request-skill-update`, the feedback skill of the TRES Finance plugin for Claude Code, Claude hears the user out, proposes a category, confirms it, and then names the skill or MCP tool concerned unless the feedback is general. The skill's table of known skills describes what each one does. The comments below are illustrative and show how subject and category pair up.

Wrong results or errors make a Bug report. A user who says the swap repricing left residuals in the clearing account is describing `tres-asc845-swap-reprice-skill`, whose job is ASC 845 repricing that zeroes them. An error while adding an explorer transaction to the TRES ledger points to `tres-explorer-tx-to-ledger`, and a wrong match between a transaction and an ERP invoice or bill points to `tres-invoice-bill-matching`.

A feature that works but could have better UX, formatting, flow or performance is an Improvement. A correct but hard-to-read flow diagram concerns `tres-tx-story`; a slow route through reconciliation gaps concerns `tres-recon-gaps`.

Asking for a capability that does not exist yet is a Feature request. Such a request might touch `tres-cost-basis`, which handles cost basis calculation, strategy, issues, reevaluations and exports, or `tres-rollup-rules`, which covers sub-transaction rollup rules that aggregate transactions.

When the TRES MCP itself returns wrong data, omits fields or behaves unexpectedly, the category is MCP / data issue. A user might notice this while running `tres-asset-balance-validation`, the skill that validates balances against DeBank.